A game developer added a slash command through her Claude Code mod, typed it, and got this back:

```
first-mod registered /tally but no answer came back
```

This reply, like `no command.run hook answered it`, has two kinds of cause. The first is that no hook answered: the mod's module lacks a `command.run` hook (the hook that handles a command), the hook's filter names some other command, or the hook returned `next(e)`. The second is that Claude Code skipped the hook, which happens when a hook throws, exceeds its time limit, or returns the wrong shape. Passing `focus: false` to `$.ui.open` is one way to end up skipped. She checks first that a `command.run` hook exists for `/tally`, then removes any `focus: false` from her `$.ui.open` call.